Some findings in a validation report prevent you from submitting a plugin to the Claude plugin directory at all. One example is submitting a folder without `.claude-plugin/plugin.json`, the plugin's manifest, which the report titles **No plugin.json**. Correcting the problem isn't enough alone, because validation must also run again before submission opens up. Findings of this kind have the Blocks result, and the developer portal's report marks them **Blocking**.